On the train to a client meeting, a freelance interior designer notices that one slide in her Claude-made deck has the wrong room name and that another needs a rewrite. Her laptop is in her bag, and she has only her phone in hand.

Claude artifacts, the decks, docs, designs and other items Claude makes beside a conversation, can be changed in several ways. A user can edit directly on the canvas or on a phone, leave a comment for Claude, or ask for the change in the conversation.

The designer can fix the room name herself on her phone. For the slide that needs rewriting, she can leave a comment for Claude or describe the change in the chat. Once she is at a desk, editing on the canvas is also available.